The firmware team behind a smart thermostat wants its release checklist for an agent stored beside the code, so that both change in the same commits. Keeping an uploaded copy in step with the codebase sounds like a chore.

Claude Managed Agents can load skills, which are reusable packages of workflows and best practices, straight from a codebase. When a session mounts a repository through the `github_repository` resource, the platform scans the repository's root `.claude/skills` directory at session start. Each skill it finds becomes available to the agent. The team would commit the checklist as `.claude/skills/release-checklist/SKILL.md` and mount the repository on the session.

This works in cloud sandboxes only. Self-hosted sandboxes, where the developer's own worker runs the file and bash tools, don't support `github_repository` resources and so can't load repository skills. Because the content loads with no review step, the team should mount only repositories it trusts.